**Q: Settings for a Zoom RTMS bot that really can't miss a meeting?**

Use the aggressive profile that the Zoom plugin's RTMS (Real-Time Media Streams) bot example provides for a high-priority production bot. The plugin is a partner-built Claude plugin in anthropics/knowledge-work-plugins.

```bash
export RTMS_CONNECTION_MAX_ATTEMPTS=10
export RTMS_CONNECTION_RETRY_DELAY_MS=3000      # 3s
export RTMS_RECONNECT_MAX_ATTEMPTS=5
export RTMS_RECONNECT_BASE_DELAY_MS=1000        # 1s
export RTMS_KEEPALIVE_INTERVAL_MS=3000          # 3s (minimum)
```

With these values the bot makes up to ten initial connection attempts three seconds apart, and up to five mid-stream reconnections starting from a one-second delay. Both attempt counts sit at the top of the example's recommended ranges, and the keep-alive ping runs every three seconds, the minimum interval.